**Multi Round-Trip Requests in MCP**

Multi Round-Trip Requests is the message pattern that the Model Context Protocol (MCP) specification, revision 2026-07-28, uses when a server needs client input to complete a request. That input can be sampling, elicitation, or roots. The server answers the request with an `InputRequiredResult`, and the client then retries the request with the matching `inputResponses`.